Kenji, a computer-vision researcher, wants every picture from a Zoom meeting written to a file on his Linux machine, and he is unsure how many bytes to copy per frame.

The Raw Recording guide in the Zoom plugin, a partner-built Claude plugin in Anthropic's knowledge-work-plugins repository, answers this. He subclasses the Zoom SDK's `IZoomSDKRendererDelegate` and overrides `onRawDataFrameReceived`. Frames are I420, that is YUV 4:2:0, stored as contiguous planar data. He reads the size from `GetStreamWidth()` and `GetStreamHeight()`, writes the Y plane at width × height bytes, then the U and V planes at (width/2) × (height/2) bytes each:

```cpp
class VideoRawDataDelegate : public IZoomSDKRendererDelegate {
public:
    void onRawDataFrameReceived(YUVRawDataI420 *data) override {
        int width = data->GetStreamWidth();
        int height = data->GetStreamHeight();
        yuvFile.write(data->GetYBuffer(), width * height);
        yuvFile.write(data->GetUBuffer(), (width/2) * (height/2));
        yuvFile.write(data->GetVBuffer(), (width/2) * (height/2));
    }
};
```